**All MCP tools load upfront on an older Agent Platform model**

If Claude Code on Google Cloud's Agent Platform puts every MCP tool definition into context despite `ENABLE_TOOL_SEARCH=true`, check the model. Models released on that platform before Claude Opus 4.5, Sonnet 4.5, and Haiku 4.5 run on serving stacks that refuse a required beta header, so on-demand loading is unavailable there. Those three models and their successors defer tools by default, just as the Anthropic API does. The feature gated by this model cutoff is MCP tool search.